**Q: Our SSH hosts have a launcher that starts Claude Code. Does Claude Desktop on 3P still send its credential, and do the refused credential types still block us?**

Neither applies. Where the host's launcher starts Claude Code for an SSH remote session, Claude Desktop on third-party (3P) passes no inference credential and refuses no credential kind, including kinds that otherwise make a session fail at its start.

Claude Code then uses the credential that the launcher sets or that the SSH account's own environment sets. On Google Cloud's Agent Platform, it can use the account's application default credentials. A device without `claudeCodeProcessWrapperEnabled` set to `true` skips the launcher.